`BetaConnectorRequestResolvedBy` is a union type in the Claude platform's beta Connector Requests API, the set of endpoints for listing, retrieving, approving and denying members' requests for directory connectors. A value of this type takes one of two forms: a `BetaConnectorUserActor` or a `BetaConnectorAPIActor`.

```
BetaConnectorRequestResolvedBy = BetaConnectorUserActor or BetaConnectorAPIActor
```